**Q: Minimum permissions for setting up EFS in the Claude Console?**

You need the Organization Admin role. That role is the prerequisite for setting up Enterprise Frontier Safeguards (EFS), which is in beta, and an Organization Admin is also the person who accepts the terms for the organization on Claude Platform.

Acceptance adds one ability to the role: an Organization Admin can then turn off Anthropic Human Review. Treat that switch with care. On Claude Platform, turning Human Review off for a workspace turns on Access Transparency for it, which records Anthropic personnel access to the data it covers and can't be turned off later. In a workspace with EFS, Human Review is always off, so your organization must review any Safety Cases that Anthropic sends.